The ip-legal plugin's `cease-desist` skill, in Anthropic's claude-for-legal repository, gives a model for stating facts in a cease-and-desist letter. It holds that "You sold product X on [URL] bearing the mark [Y] on [date]" beats "You have been infringing our rights." The skill's stated reason is that "Adjectives tell on a thin record," meaning that they give away a weak factual basis.